An SEO specialist named Tomás has just taken on an online bicycle shop. Before planning articles, he wants to find out which search terms suit the site, how hard they are to rank for, and what a rival shop is doing.

Abency, a plugin in the Claude marketplace that connects Claude to a marketing agency, lists keyword research and SEO tracking among the things users can do from Claude. SEO means search engine optimization, and keywords are the terms that people type into a search engine. Four of Abency's tools begin with the `keywords_` prefix:

```
keywords_analyze_competitor
keywords_difficulty
keywords_for_site
keywords_generate_clusters
```

Their names refer to competitor analysis, difficulty, keywords for a site, and cluster generation. Abency says the work is done in natural language, so Tomás would put his questions to Claude in ordinary sentences rather than open a dashboard.